"You do not have permission to publish this server" is an MCP Registry error meaning that the authentication method in use doesn't match the namespace format of the server's name. The namespace is the prefix of the `name` value in `server.json`, the metadata file for a Model Context Protocol (MCP) server. With GitHub authentication, for instance, the name must start with `io.github.your-username/`. The Registry, currently in preview, verifies control of the namespace under every authentication method.